`agents.create()` and `sessions.create()` should never share an unguarded block in Claude Managed Agents code. An agent is a reusable, versioned configuration, while a session is one run of it. Placing both calls together creates a new agent on every run, which is the #1 Managed Agents anti-pattern. When everything must live in a single Python script, put agent creation under this guard and save the resulting ID:

```python
if not os.getenv("AGENT_ID"):
```